Non-technical builders faced two barriers with earlier app-building tools. They had to think like developers instead of describing the result they wanted, and even when the backend worked, the interface looked raw and needed significant redesign by developers or designers before production. These are the gaps that, according to Anthropic's case study, Base44 needed an AI to close by understanding natural language and producing apps that worked and looked professional from the start.